**Worked example: matching a support department's work to Claude in Microsoft Foundry**

Consider a hypothetical company that already runs on Azure. Its support department has four jobs that it would like help with, and its developers write in C# and Python. The exercise is to check each need against what Anthropic says on its Claude in Microsoft Foundry page, where the claims describe Claude generally and name no model version.

**Job 1: sorting incoming tickets.** Ticket triage, meaning the sorting of support requests as they arrive, is listed under Anthropic's customer support use case.

**Job 2: resolving cases that take several steps.** Anthropic says that Claude can handle multi-step support workflows, and also on-demand complex inquiries using rich context awareness. It adds that Claude does all of this with conversational responses and a warm tone.

**Job 3: reviewing customer survey answers.** This job falls under a different heading, productivity. The claim there is that Claude can categorize and summarize survey responses.

**Job 4: pulling details out of correspondence.** The productivity use case also covers extracting relevant information from business emails and documents. For large volumes, Anthropic's wording is that Claude can "wrangle reams of text with high speed and accuracy."

**Tooling check.** Claude in Microsoft Foundry is deployed through the Azure tools and workflows that developers already use, with software development kits (SDKs) for Python, TypeScript, C# and more. Both of the team's languages are on that list.

**Result.** Jobs 1 and 2 match the customer support use case, jobs 3 and 4 match productivity, and the developers have named SDKs for C# and Python.